**Where a plugin's organization-wide preference comes from when none was set**

A plugin in a Claude Enterprise organization's marketplace may report an `organization_installation_preference` even though nobody set one for that plugin. The value is inherited from its marketplace, and the inheritance also reaches plugins added after the marketplace value was chosen. Both synchronized and `manual` marketplaces accept such a value through the Plugins API, whereas a request aimed at a personal marketplace belonging to a member gets a `403` response. The marketplace field that supplies the inherited value is `default_installation_preference`.